The Claude API adds `/v1/traces` on its own when it builds the address for sending OpenTelemetry spans, so the address you give a destination should stop at the base. A value such as `https://gateway.example.com/otlp` works: it uses HTTPS, it names a host rather than an IP address, and it includes an optional path prefix. This base address of your observability platform's OTLP/HTTP endpoint goes in the Claude Console field called **OTLP endpoint URL**.